The Nimbus Land plugin lets a user deploy from Claude with one sentence, according to its Claude marketplace listing. Saying "Deploy this to Nimbus Land" has Claude put the artifact, page, app or project online and return the link. The listing adds that neither a Git repository nor a command line is needed for this.